Grace teaches high school computer science and prepares exercises in her code editor by talking instead of typing. She thinks between sentences, and the microphone used to cut out before she was ready to go on.

Claude Code 2.1.332 changed voice dictation in VS Code so that the microphone can stay on longer. Dictation now stops by itself after 60 seconds without recognized speech or after 10 minutes. The earlier limits were 15 seconds and 2 minutes.

The same release added two other stopping points for VS Code. Dictation stops, and says why, when the microphone stops sending audio or when the panel stays hidden. Grace keeps the panel visible while she speaks. If her microphone stops sending audio in the middle of an exercise, dictation ends with the reason given.